A lead agent that sits idle while its helpers work is a symptom worth fixing in coding agents built on Claude Fable 5.1. The idling can come from a harness that stops the lead, meaning the delegating agent, until every subagent it launched has finished. Anthropic's advice for Claude Fable 5.1 is to remove that forced pause and let the lead keep working while subagents run, an arrangement that can be described as non-blocking delegation.